Rate limits on Claude Models on Google Cloud (Anthropic managed) are managed by Anthropic, even though Google Cloud handles access and billing for the offering. Ramp limits apply as well. A ramp limit caps how fast token usage on a model can grow for the Anthropic organization tied to the Google Cloud project.